Anthropic's 2026 Agentic Coding Trends Report predicts that agentic quality control will become standard. In that practice, organizations use AI agents to review large-scale AI-generated output, checking code for security vulnerabilities, architectural consistency and quality issues that would overwhelm human capacity. The report also expects human oversight to move from reviewing everything to reviewing what matters, with intelligent systems handling routine verification and escalating genuinely novel situations, boundary cases and strategic decisions to people.